**I'm new to this. I have the ID of one review case and want only the notices about it. Also, what happens if I enter a case my key isn't allowed to see?**

Send the ID in the optional `case_id` query parameter of `GET /v1/compliance/review/notices`, the List Review Notices endpoint in the Claude API's beta Compliance API. Case IDs look like `rvc_...`. The response then contains only notices whose `case_ids` list includes that case.

For a case that your API key can't read, the endpoint returns an empty list. An empty `data` array therefore doesn't prove that a case has no notices, because lack of access looks the same. A notice also stays hidden if it names any other case your key can't read.